**The joint sweep of model, effort and thinking**

The joint sweep is the stage of a measured latency search, an eval-based comparison of many speed changes on a Claude API workload, that varies model, effort level and thinking setting together. Each combination of the three is called a configuration and is measured as a unit. They are not tuned one after another, because the result can run either way: a larger model at lower effort can beat a smaller one at higher effort on both axes, and the reverse also happens.